**Bloodwork plugin for Claude: it's just one connector and nothing else, right?**

No, it contains more than that. The Bloodwork plugin in the Claude marketplace does include a connector, also named Bloodwork, which connects to `mcp.bloodwork.md`. Two skills come with it as well. One is `bloodwork-own-results`, which reads a person's own blood test results in Bloodwork. The other is `bloodwork-reference`, which looks up blood tests in the Bloodwork reference. That makes three components in total: one connector and two skills.